**I loved how my old Claude model talked with me, but I honestly can't put into words what made it good. How do I write instructions for the new model when I don't know what to ask for?**

Let Claude draft them. Anthropic suggests that if you aren't sure how to describe the qualities you're looking for, you ask Claude to review some of the conversations you most appreciated and to craft instructions for itself based on those. For example, pick a few favorite exchanges with the older model and ask, "Review these conversations and write instructions for yourself that capture their tone and style." A project is one place that accepts custom instructions for Claude, which can help the new model adapt to your preferences.